Cache behaviour in an elevator-maintenance troubleshooting bot is steady until a long chat gets condensed. At that moment its big system prompt, which never changes, is written to the cache all over again.

The cause is how threshold compaction (Claude Messages API, beta header `compact-2026-01-12`) meets prompt caching. Every compaction yields a fresh summary, and that summary is new content that must be written to the cache. With no additional breakpoint, the cached system prompt is invalidated too and gets re-cached along with the summary.

The fix is a breakpoint at the end of the system prompt:

```json
{
  "type": "text",
  "text": "You help technicians diagnose elevator faults...",
  "cache_control": { "type": "ephemeral" }
}
```

The system prompt is then cached apart from the conversation. It stays valid and is read from cache through multiple compactions, and only the summary becomes a new cache entry.